**Could we keep a demo account, linked to our own company's Claude organization, for sales calls after launch? Anthropic has limited us to billing customers.**

Not with that link. In Claude Platform OAuth linked billing (beta), a user profile is your record for a customer, and linking ties it to a Claude organization that pays for requests. A profile linked to the organization that owns the OAuth app works only while the app's status is **Testing**.

In any other status, Claude API requests that bill the demo profile are refused with 403 `linked_billing_required`, because your organization can't pay for requests itself. Bill a customer's profile instead. Switching the demo to `bill_to: "self"` in `billing_policy` isn't a way around the refusal, since that also bills your organization.